**A date for the admin's calendar**

The IT administrator at a university press manages the organization's Claude Enterprise plan. She prefers to introduce new features on her own schedule, after she has written training notes for staff. She has so far left off the option that lets connected servers hand Claude task instructions, and she wants to know whether it will stay off if she does nothing.

According to the Claude changelog, the default is set to change. Skills from MCP servers turn on by default for eligible Team and Enterprise members on January 21, 2027. The feature, called Skills over MCP, lets a connected MCP server give Claude skills, the instructions for doing a task well, alongside its tools. Admins can keep it off by changing two settings before that date, so she needs to change both ahead of January 21, 2027.